**`docket-watcher`**

`docket-watcher` is a Claude Managed Agent template in Anthropic's anthropics/claude-for-legal repository that pairs with the litigation-legal plugin. It follows court dockets (Trellis, CourtListener) for new filings, deadlines and deliverables. A steering event, the message that directs the agent's session, takes this form:

```
Watch docket <case-id> in <court>, matter <matter-id>
```

The template's leaf workers (subagents under the orchestrator) are docket-reader, deadline-mapper and tracker-writer, and tracker-writer is the only one with the `Write` tool.